**Q: I keep seeing Jasper mentioned alongside Claude. What is it, and where do I find it?**

Jasper is a plugin listed in the Claude Marketplace on claude.com, at https://claude.com/marketplace/plugins/jasper. Its tagline there reads "Keep every Claude session on-brand," and the page has an "Add to Claude" link. That tagline sums up the purpose the listing gives the plugin: carrying a company's brand material from Jasper, such as its brand voices and style guides, into Claude so that what Claude produces matches the brand. The page also names the 12 tools that come with the plugin, among them `generate-content` and `search-knowledge-base`.